Before swapping the connect token of an existing Claude Enterprise MCP tunnel, check what the tunnel's page in claude.ai displays. A page with no **Connect tokens** section, or one showing a **Beta** badge or **Beta token**, belongs to a research preview tunnel. For that kind of tunnel, the token replacement steps are not the starting point. The guidance to read first is Upgrading from research preview.